Two options of `ant auth login` can get an organization admin the `org:admin` scope in Claude's `ant` CLI, and they give different tokens. The usual one keeps everything that a sign-in already requests and adds the admin scope, and it is spelled `--admin`. The second is reserved for a failed attempt that reports `This organization doesn't allow signing in without an API key`. Its token handles organization management and has no ability to call Claude. You request it by substituting `--scope "org:admin"` for the first flag.

```bash
ant auth login --profile admin --scope "org:admin"
```